An application running Claude Opus 4.8, Claude Mythos 5, or Claude Fable 5 might need to add a system message after a conversation has already begun. As stated on July 15, 2026, in a correction of earlier availability notes, this worked without a beta header on Claude Models on Google Cloud (Google managed), on Claude in Amazon Bedrock, and on the Claude API. The feature's name is mid-conversation system messages.